**Cache diagnostics in Go: once per conversation, or on each request?**

*I set `Diagnostics` on the opening request of my multi-turn conversation and figured it would stay on. Is that right?*

No. With the Anthropic Go SDK, cache diagnostics for Claude API prompt caching require the `Diagnostics` field on every turn. From the second turn onward, it carries the ID of the previous message in `PreviousMessageID`:

```go
Diagnostics: anthropic.DiagnosticsParam{PreviousMessageID: anthropic.String(previous.ID)},
```

In that line, `previous` is the preceding message, so keep it around and update it as the conversation advances. The opening turn has no earlier message and sends an explicit null, using the `github.com/anthropics/anthropic-sdk-go/v2/packages/param` package:

```go
Diagnostics: anthropic.DiagnosticsParam{PreviousMessageID: param.Null[string]()},
```